**If we switch from Claude Opus 5 to a newer model, does the discount for cached reads stay the same?**

Not necessarily, because the price of a prompt caching read is a percentage of the base input price that varies by model:

- 2.5%: Claude Fable 5.2, Claude Mythos 5.2, Claude Fable 5.1, Claude Mythos 5.1
- 5%: Claude Opus 5.6, Claude Opus 5.5, Claude Sonnet 5.6, Claude Sonnet 5.5
- 10%: other models, such as Claude Opus 5

In dollars, Claude Opus 5 reads cost $0.50 per million tokens (10% of $5). Claude Opus 5.6 works out to $0.20 (5% of $4), and Claude Fable 5.2 also lands at $0.20 (2.5% of $8). Look up the rate for the specific model you're moving to.